Picture a tool loop that runs cleanly until your code trims an old message, after which the Claude API answers the following request with a 400. Swapping the system prompt or altering the tools can produce the same result in the beta SDK tool runner. Leaving thinking unrequested offers no protection. The likely cause is that the edit invalidated the thinking blocks positioned after it, which happens on models that have preserved thinking.